**Is `startSpan()` all I need before calling the SDK?**

*In my Java code I call `tracer.spanBuilder("summarize_issues").startSpan()` and then go straight to the Anthropic SDK call. A reviewer flagged it as incomplete. What's absent?*

Two pieces: making the span current and ending it. The full OpenTelemetry pattern for wrapping an Anthropic Java SDK call looks like this:

```java
Span span = tracer.spanBuilder("summarize_issues").startSpan();
try (Scope scope = span.makeCurrent()) {
    // SDK call
} finally {
    span.end();
}
```

`span.makeCurrent()` returns a `Scope`, and the try-with-resources block closes it when the block exits. The SDK call belongs inside that block, so `summarize_issues` contains the SDK span, which contains the Claude API span. Putting `span.end()` in `finally` ends the span even if the call throws.